Claude in Microsoft Foundry handles inference geography through the deployment type. A deployment hosted on Azure can be created as US Data Zone Standard, which keeps inference within the United States. Its effect is equivalent to sending `inference_geo: "us"` on the Claude API, and so is its price: Foundry deployments of the US Data Zone Standard type are charged the same 1.1x pricing multiplier.